Step 1 of drafting an AI diligence statement (a disclosure of AI's role in a piece of work) with an AI tool is to describe the project and the specific tasks AI performed. More detail yields a more precise and useful statement. For a competitive landscape analysis, a prompt can say that Claude summarized five competitors' pipelines, trial results and partnerships from supplied SEC filings, press releases and published trial data. It can add that the author checked each summary against the originals, corrected two mischaracterized trial phases and added internal interpretation, then request a concise but specific statement.